Immediate reporting to the sponsor is the investigator's duty for any serious adverse event in a drug trial. The duty applies whether or not the event is considered drug related, and it includes events already listed in the protocol or investigator brochure. Each report has to assess whether there is a reasonable possibility that the drug caused the event. The FDA clinical protocol template in Anthropic's clinical-trial-protocol skill cites the rule as 21 CFR 312.64(b).